**Loosening the sandbox asks; tightening credentials doesn't**

A security engineer is drafting company-wide sandbox rules and wants to know which lines will interrupt developers on API keys.

In Claude Code server-managed settings (Claude for Teams and Enterprise), sessions that ask for approval prompt for sandbox settings that weaken isolation or let the sandbox proxy read, reroute or authenticate traffic:

```text
sandbox.network.tlsTerminate
sandbox.network.httpProxyPort
sandbox.network.socksProxyPort
sandbox.credentials
sandbox.allowAppleEvents
sandbox.allowNestedUserNamespaces
sandbox.allowNewRepositories
sandbox.enableWeakerNestedSandbox
sandbox.enableWeakerNetworkIsolation
sandbox.filesystem.disabled
sandbox.network.allowAllUnixSockets
sandbox.network.allowUnixSockets
sandbox.network.allowMachLookup
```

One exception helps her. A `sandbox.credentials` block holding only `deny` rules or `"preset": "standard"` needs no approval, because it restricts the sandbox and hands the proxy no credential. For everything else listed, developers must accept the dialog, and Claude Code exits if they reject it.